**Q: Did DoorDash's CTO really ask teams to turn 12-week projects into four-week ones using AI?**

Yes, and four weeks was the maximum in his example. Andy Fang, co-founder and CTO of DoorDash, said he had challenged the entire team to "try to get projects done in 3 to 5x less time," using AI to do so. He illustrated it this way: if a project would have taken 12 weeks the previous year, try to finish it in at most four. Fang described the challenge in an Office Hours conversation with Boris Cherny, creator of Claude Code at Anthropic. He said he posed it once DoorDash had broad Claude adoption across the organization and was seeing what he called "massive increases in throughput."